**Four mistaken beliefs about streaming with the Anthropic Ruby SDK**

Streaming delivers a Claude API response in pieces while it is generated. Each belief below sounds reasonable and leads to broken Ruby code.

*"Streaming is an option that I pass to `create`."* In the Ruby SDK it is a separate method. `client.messages.create(..., stream: true)` raises `ArgumentError`, and that error signals that the wrong method was chosen. Replace the call with `client.messages.stream(...)`.

*"I can read the stream helpers in any order."* The order is fixed for two of them. `stream.text` yields the text pieces, and `stream.accumulated_message` waits for the end of the stream and returns the message. Once the stream is consumed, `stream.text` has nothing to yield, so this version prints no text:

```ruby
message = stream.accumulated_message
stream.text.each { |text| print(text) }
```

When text output is missing, look for an earlier call that consumed the stream, then put the `stream.text` loop first.

*"Beta features need different stream-handling code."* The entry point changes and the helpers do not. A streamed request that needs beta features goes through `client.beta.messages.stream(..., betas: [...])` in place of `client.messages.stream`, and calls such as `stream.text` and `stream.accumulated_message` are available on the result as before.

*"Tool input shows up already parsed while the stream is running."* On a stream created with `tools:`, the input for a tool call arrives in fragments. The parsed form is on the accumulated message, in the content blocks whose type is `:tool_use`:

```ruby
stream.accumulated_message.content.each do |block|
  puts block.input if block.type == :tool_use
end
```